A fintech team deploys its support agents from GitHub Actions with no stored key. Only pushes to the main branch of one repository should get access, and their draft recognizes that repository by its name.

Workload Identity Federation on the Claude API uses a federation rule to decide which identity tokens can be exchanged for access. The rule should match on `claims` that identify the workload: the repository, its owner, the branch or environment, and the event that started the run. Claims holding IDs are preferable to names, since someone can reuse a name after a rename or deletion. On GitHub Actions, `repository_id` identifies the repository.

With the Anthropic Terraform provider, this goes inside `anthropic_federation_rule`:

```hcl
match = {
  claims = {
    repository_id       = var.github_repository_id
    repository_owner_id = var.github_repository_owner_id
    ref                 = "refs/heads/main"
    event_name          = "push"
  }
}
```

Both variables are strings that hold GitHub's numeric IDs.